Jamal, a field technician at a solar installer, heard that his company now lets staff download their own Claude chats. He searched the app on his Android phone and found nothing.

Personal exports aren't available in Claude for iOS or Claude for Android. Once an Owner or Primary Owner has turned on "Allow members to export their own data," members of the organization export from Settings > Privacy in Claude on the web or Claude Desktop, so Jamal needs to use one of those. His export will cover his own chats and links to artifacts he owns. It won't include the contents of uploaded files, such as the equipment manuals he attached to his conversations.